# A conversation about sending a gateway token and an API key together

**Developer:** Our gateway checks an authentication token, and the Claude API behind it needs a key. We gave our TypeScript client both. After upgrading to `@anthropic-ai/sdk` v1 for API version `2026-10-21`, the constructor throws.

**Colleague:** That is the `TypeError` for two credentials. `new Anthropic()` and each `withOptions()` call accept at most one of `apiKey`, `authToken`, `credentials`, `config`, and `profile`, with `null` and `undefined` not counting. In v0, `{ apiKey, credentials }` sent the key and ignored `credentials`; that throws now too.

**Developer:** Why did both work before?

**Colleague:** They had separate headers. TypeScript v0, Python v1, and C# v12 sent the key and the token side by side. Now they share `Authorization`, so a client holds one.

**Developer:** How do we keep our setup?

**Colleague:** Keep `authToken` as the credential and set the key as a default header:

```typescript
const client = new Anthropic({
  authToken,
  defaultHeaders: { "X-Api-Key": apiKey }
});
```

In Python, pass the token as `auth_token` and put `X-Api-Key` in `default_headers`.

**Developer:** Does the gateway change?

**Colleague:** Yes. It must remove its `Authorization` header before forwarding, because the Claude API expects one credential for each request.

**Developer:** Elsewhere we write `apiKey: null` when we copy a client to use a token.

**Colleague:** You can drop it. `client.withOptions({ authToken })` replaces the copied client's credential on its own.

**Developer:** And our C# service?

**Colleague:** The `Anthropic` package v13 also holds one credential: `ApiKey`, `AuthToken`, or `ClientOptions.Credentials`. If it set both a key and a token under v12, it needs rework.